When a desktop extension (a local Model Context Protocol server packaged for Claude Desktop) misbehaves, its logs are the place to look, and they are available in the Extensions settings panel. Problems specific to the protocol are covered in the MCP debugging guide. Alongside reading the extension logs, the developer turns on one option in Claude Desktop settings: debug logging.